**Q: Self-hosted Managed Agents. Reference notes in a `read_only` memory store. Need the files in the sandbox to match the store for the whole session. What config?**

Take away the tools that can write around the restriction. With Claude Managed Agents (beta) in a self-hosted sandbox, `access: "read_only"` already makes `write` and `edit` refuse changes, but `bash`, custom tools and MCP servers served from the sandbox aren't blocked locally. Two steps close that gap:

1. Disable the `bash` tool for that agent.
2. Give the agent no custom tool or MCP server that writes to the sandbox's filesystem.

Avoid mounting a read-only volume at the store's path as a shortcut. That puts a directory there, and the worker fails the work item when something already exists at that path.